**Events that set `updated_at` on a Claude Academy enrollment**

`updated_at` holds whichever of three times is latest: when Claude Academy recorded the enrollment, when its status or badge last changed, or when the member moved it to your organization. The C# and Go SDKs name it `UpdatedAt`, Java uses `updatedAt()`, and PHP uses `updatedAt`. Working through lessons leaves the value alone unless the status changes, so this Admin API field is unsuitable for measuring how active a member is.